**Q: I already write MCP servers that expose tools. If I want to build an MCP App with a real interface, is knowing tools enough?**

It's a start, but learn resources too. MCP Apps are interactive UI applications built on the Model Context Protocol (MCP), and they combine two MCP primitives: tools and resources. In a typical MCP App project, the server registers the tool and also serves the user interface as a resource. Someone who has only written tools knows one half of that pairing. Familiarity with both primitives is a recommendation, so a gap won't block you from starting, but reading up on MCP resources before building your first MCP App is worthwhile.